**Worked Example: One Question Through the AWS Web Search Plugin**

Suppose a user has added AWS Web Search, a plugin from the Claude marketplace, and asks Claude for recent articles on a topic from two particular websites. The plugin draws on a web index operated by Amazon and is served through the user's own AWS account. The steps below show which of its features bear on this request.

**The tool.** Only one tool is listed for the plugin, `amazon-web-search___WebSearch`, so it is the one that the search uses.

**The scope of the search.** The request mentions both websites and recency. The plugin's listing says that Claude can narrow a search to specific domains or to a publication-date window. The first option matches the user's interest in two websites, and the second matches the interest in recent material.

**The administrator's rule.** An administrator may have set a domain blocklist on the AgentCore Gateway, the gateway that the plugin's searches run through. If so, the blocklist applies to this search, because it applies to every search.

**The results.** Each item returned has a title, a URL, a publication date and an extract relevant to the query. For this request, the URL shows which website an item came from, and the publication date shows how recent it is.

**The answer.** The listing states that results include these details "so Claude can cite every claim," which fits the plugin's stated purpose of providing current, cited web results.